The manager of a small construction outfit has several crew leads buying materials on company cards. She wants the week's total, any unusually large purchase, and a count of expenses still lacking receipts.

The Card spend section of the business-pulse skill, in Anthropic's Small Business plugin, draws on Ramp or Expensify when they are connected. From Ramp, Claude sums the window's transactions with `ramp_get_transactions` and calls out any single transaction over 500 in the business's currency. It reads the account balance with `ramp_get_ramp_business_account_balance`, which is read-only. From Expensify, it uses the read-only `Search` for card spend and to count expenses without receipts. A lumber purchase of 620 on a Ramp card would be called out individually, while one of 300 would only count toward the total.